Until they are deleted, session transcripts in Claude Managed Agents (beta) persist, because sessions are stateful resources. This holds for sessions that a scheduled deployment launches on its cron schedule as much as for any other session. Managed Agents is not HIPAA-eligible, a status shared by every sub-feature. Nor is it eligible for zero data retention (ZDR), apart from one case, which is self-hosted Managed Agents under Legacy ZDR.